**My `PermissionRequest` hook returns `setMode` with `bypassPermissions`, but Claude Code doesn't switch. Bug?**

Likely not. A hook can only move the session to `bypassPermissions` if bypass mode was already available when the session started. That means one of these:

- `--dangerously-skip-permissions`
- `--permission-mode bypassPermissions`
- `--allow-dangerously-skip-permissions`
- `permissions.defaultMode: "bypassPermissions"` in user, `--settings`, or managed settings

Two things also prevent it: bypass mode being disabled through `permissions.disableBypassPermissionsMode`, and a session started in restricted mode. Check how you launched Claude Code against that list. Note too that Claude Code never saves `bypassPermissions` from a hook's `setMode` entry as your `defaultMode`.